**Why setup doesn't run on a `kubectl apply` tunnel deployment**

A team that deploys a Claude Enterprise MCP tunnel with `kubectl apply` has no setup run to repeat. The reason is the install's certificate option: `kubectl apply` requires you to supply the server certificate yourself, and setup is not run under that choice. The same holds on other deployment tools, so before trying to rerun setup, check whether the certificate option is your own server certificate.